**Security-guidance plugin: common reasons a layer skips**

The security-guidance plugin for Claude Code reviews Claude's code changes in three layers: a per-edit pattern check, an end-of-turn diff review and a commit review. Three conditions commonly cause a skip:

- The directory is not a git repository, so the end-of-turn and commit reviews have no git state and skip.
- The session has no Anthropic authentication and no third-party provider configured, so the model-backed reviews skip and only the per-edit check runs.
- A `security-patterns.yaml` file exists but PyYAML is not importable, so the file is ignored; `security-patterns.json` is the replacement.